**Q: I switched the SAML email attribute in our OneLogin Claude app to Email. That carries over to provisioning too, right?**

No. SCIM provisioning and SAML login have separate mappings, and editing one leaves the other as it was. On Enterprise plans and Console organizations using SCIM, update both:

1. In Applications → [Claude app] → Parameters, find the row for the email attribute Claude receives and set Value to Email.
2. In the SSO tab (or Parameters, for SAML attributes), point the email attribute at that same Email field.
3. Click "Save."

Existing records won't change until you run a full re-sync of provisioning afterward, since an incremental sync doesn't update them.